Grabbing the first `id` found in a response seemed safe to the developer of a florist network's revenue assistant. In a paused response that first ID begins with `srvtoolu_`, and it is the wrong one to answer.

The assistant relies on programmatic tool calling on the Claude API, where Claude's script in a code execution container (`code_execution_20260120` or later) calls the app's tools. The `srvtoolu_...` ID belongs to the `server_tool_use` block that holds the script. The call awaiting data is the programmatic `tool_use` block, with an `id` such as `toolu_def456`, and the `tool_result` must reference that. In Python:

```python
{
    "type": "tool_result",
    "tool_use_id": "toolu_def456",
    "content": '[{"customer_id": "C1", "revenue": 45000}, {"customer_id": "C2", "revenue": 38000}, ...]',
}
```

Selecting blocks by `"type": "tool_use"` and copying each block's own `id` gives the right value.